Keep PHI, meaning protected health information, out of one particular kind of session on Microsoft Foundry, even if your organization has HIPAA readiness for its other Claude calls there. HIPAA readiness is Anthropic's arrangement for handling PHI, and it has exclusions that deserve a check before any such data is sent. The sessions singled out as uncovered on Foundry are those of Claude Code.